# Choosing a hands-off permission mode in Claude Code

Claude Code offers six permission modes (Manual, Accept edits, Plan, Auto, Don't ask and Bypass permissions), and each draws its own line between actions that run freely and actions that need approval. Picking one replaces a stream of individual approval prompts with a single decision about how far you trust Claude on this job. When you want Claude to work without supervision at each step, three questions narrow the choice.

**Do you want Claude to work on its own, with a check on what it attempts?** Choose Auto, the mode to reach for in hands-off work. Claude proceeds by itself, and a separate classifier model reviews most actions before they execute. The classifier guards intent: it looks for moves that escalate beyond what you actually asked for.

**Will the run be unattended, with nobody there to approve a prompt?** Choose Don't ask. It fits CI pipelines, scheduled jobs and overnight batches. Claude can use the tools you pre-approved and whatever needs no approval in Manual mode, such as file reads inside your working directories. Any action that would have prompted is auto-denied, so the run continues instead of waiting for an answer that will never come.

**Is Claude Code running inside an isolated container or virtual machine, and do you want no checks at all?** Only in such an environment should Bypass permissions be used. It skips every check and is the equivalent of the `dangerously-skip-permissions` flag. Outside an isolated container or VM, pick a different mode.